Episode titles for a podcast network come from a script written for Claude Haiku 4.5. It turns up the randomness to get livelier ideas, and it types the first words of the model's reply, "Title:", so that the answer starts in the right format. After the switch to Claude Haiku 5.5, the requests fail.

Two separate breaking changes apply. The randomness settings are sampling parameters, and on Claude Haiku 5.5 they can return an error, so the request should leave out all three: `temperature`, `top_p`, and `top_k`. Writing the start of the reply is assistant message prefill, which returns an error on Claude Haiku 5.5. The `messages` array has to finish with a user turn, so the developer deletes the trailing assistant message containing "Title:" and asks for that format in the user message instead.